Versioning, regular updates and support make a marketplace slash command for Claude Code maintainable. Thorough testing and the handling of edge cases make it reliable, while great UX (user experience) and responsiveness to feedback make it user-focused. These definitions come from the command-development skill in the plugin-dev plugin, which lists all three under Marketplace Success in its `marketplace-considerations.md` reference.